An automation developer named Kofi runs a job that withdraws unanswered invitations to his agency's Anthropic organization. One run comes back with HTTP status 403, and his error handler, written only for generic failures, prints nothing useful.

His job calls the Claude API's Delete Invite endpoint, `DELETE /v1/organizations/invites/{invite_id}`, a beta organization endpoint for deleting a pending invite. Two kinds of failure are possible here. Like any method of the API, it can return the general HTTP errors. It can also return the specific error code `sandbox_egress_restricted`, which arrives with HTTP status 403. That code appears in the response body as the value of `error.details.error_code`.

Kofi updates the handler. On a 403 it checks whether `error.details.error_code` equals `sandbox_egress_restricted` and reports that code by name, while the existing branch continues to cover the general HTTP errors.